The `bar-prep-questions` skill, part of the law-student plugin in Anthropic's claude-for-legal repository, describes the US bar exam as "in transition". By its account, as of the July 2026 administration the NextGen Bar Exam, developed by the NCBE, had launched in some jurisdictions. Other jurisdictions continued to administer the traditional Uniform Bar Exam (UBE), made up of the MBE, MEE and MPT. The skill places state-specific exams, such as those of California, Louisiana and Puerto Rico, in a category of their own.